Figuring out the best next steps for a developer, based on everything that has happened so far in the session, is the job that Windsurf's Anshul Ramachandran described for Claude. He said the model, whose version he did not specify, keeps that full context throughout the conversation. His account, given in an Anthropic customer case study, covers some of the reasoning and planning parts of Cascade, Windsurf's AI coding agent.